**Q: Seedance 2.0 credit cost per clip length on QuickDesign?**

The QuickDesign skill (quickdesign plugin, anthropics/claude-plugins-community) states that Seedance 2.0 cost is linear per second, at about 40 credits per second for 1080p reference-to-video (R2V). It reports these figures as validated empirically:

| Duration | Cost (credits) |
|---|---|
| 4-5s | 160-200 |
| 8s | 320 |
| 11s | 440 |
| 12s | 480 |
| 13s | 520 |
| 14s | 560 |
| 15s | 600 |

Each extra second in a segment adds about 40 credits at that setting. The rate is the skill's own figure and applies to 1080p R2V.